**Q: Surely some Claude API speedups are no-brainers, like prompt caching? I'd like to switch on the safe ones without testing.**

No latency lever is free, and that includes the ones that look harmless. Prompt caching may yield a gain in seconds too small to see on your workload. A display setting can delay the first text. A change to your agent loop can move seconds in either direction, making the task shorter or longer.

A change that adds no dollar cost can still alter answers or fail to cut the wait. Treat each one as a proposal until two checks pass on your own workload: an eval shows quality held, and a measurement shows the wait fell. If the difference sits inside the noise, the honest result is "can't tell".